**Q: Hook for when someone runs `/add-dir` in Claude Code? Does it also catch directories added from the SDK?**

The event is `DirectoryAdded`, and it catches both. Claude Code fires this hook event when a working directory is added mid-session, through either of two routes: the `/add-dir` command or the SDK `register_repo_root` control request. One handler therefore covers a person adding a directory interactively and a program adding one through the SDK.

The event concerns additions made in the middle of a session. If you want to respond to Claude moving between directories with `cd` instead, the event for that is `CwdChanged`, which fires when the working directory changes.